**Q: If production uses `between_tools` on Claude Sonnet 5.5, isn't replaying those captures as `adaptive` cheating? I want honest drop numbers.**

The numbers stay honest, and there is no way around the rewrite. Claude Sonnet 5.5's `"between_tools"` thinking type rejects `block_binding`, the beta field that opts a request into preserved-thinking enforcement. A captured `between_tools` request can therefore be measured only by replaying it under the `thinking-binding-controls-2026-08-01` header with:

```json
"thinking": {"type": "adaptive", "block_binding": {"prefix_mismatch_behavior": "drop_block"}}
```

The check compares `system`, `tools` and the earlier messages against what each thinking block recorded. The thinking configuration lies outside that compared prefix, so switching the type leaves the verdict the same.